**Q: Setting model quality aside, why did Cursor choose to build on Anthropic?**

Principles, according to Cursor co-founder Michael Truell, who was asked this directly in a Q&A with Anthropic. He said Anthropic's commitment to principles is well known when it comes to safety, but that it also extends to how the company serves customers. In his words, "From the start, there's been a commitment to really being a platform that folks can build lasting businesses on top of, and that comes from being principled." That is Truell's own assessment as a customer whose AI coding platform, Cursor, uses Claude models.